**I'm writing one wrapper around the Claude Messages API for four models: Claude Opus 5.5, Claude Sonnet 5.6, Claude Haiku 5.5 and Claude Opus 5. Can it send the same "no thinking" flag to all of them?**

No, because acceptance of `thinking: {"type": "disabled"}` depends on the model. Claude Opus 5.5 and Claude Sonnet 5.6 answer it with a 400 error whatever effort level you set in `output_config.effort`, so your wrapper should never send it to those two.

Claude Haiku 5.5 and Claude Opus 5 refuse it in two situations. The first is effort at `xhigh` or `max`. The second is a change of effort level made mid-conversation through a per-message `output_config`. In those cases, leave the `thinking` field out or send `thinking: {"type": "adaptive"}`.